**Documenting `fill_form.py`**

The entry for `fill_form.py` in an example PDF form Agent Skill consists of a one-line purpose and a command:

````markdown
**fill_form.py**: Apply field values to PDF

```bash
python scripts/fill_form.py input.pdf fields.json output.pdf
```
````

The script lives in the Skill's `scripts/` folder and is invoked with three arguments, in the order `input.pdf`, `fields.json`, `output.pdf`.